# Forum Thread: Same Code, New AWS Account, Sudden 400s on Claude Opus 5.5

**Question.** Our agent rebuilds its system prompt every turn and sends thinking blocks back to Claude Opus 5.5 on Amazon Bedrock. Our old AWS account has shown no errors. A second account, which first called Claude on Bedrock in September 2026, gets 400s. Why?

**Accepted answer.** Rebuilding `system` fails the prefix check, which tests whether `system`, `tools`, and earlier messages match what preceded each thinking block. With `prefix_mismatch_behavior` unset, Opus 5.5 is a "Possible 400 error" model, along with Claude Fable 5.1, Sonnet 5.5, and Haiku 5.5. On Bedrock the error for these models applies to AWS accounts whose first use of any Claude model there was on or after August 31, 2026. Accounts that began earlier can see either result, so your old account has no promise of staying quiet.

Quiet isn't healthy either. Without an error, the failing blocks are billed as regular input and Opus 5.5 leans on reasoning about content you've since replaced. The other five models with preserved thinking are listed as a plain 400 error: Claude Fable 5.2, Mythos 5.2, Mythos 5.1, Opus 5.6, and Sonnet 5.6. Message Batches API items are an exception to both groups.

Your choices are to go append-only so that your code stops causing failures, to send `"error"` on every request and catch each 400, or to stay unset and both catch the 400 and watch for failing thinking that reached Claude. The setting requires the beta header `thinking-binding-controls-2026-08-01`.

After a 400, `"drop_block"` on that conversation's later requests is the recovery. It has a cost, so keep it off your other conversations.